**Finding network and package settings in a Claude API environment response**

To see the network settings of a cloud environment, look at `networking`, which in Anthropic's sample has `"type": "limited"`, the booleans `allow_mcp_servers` (`false`) and `allow_package_managers` (`true`), and an `allowed_hosts` list holding `api.example.com`. For packages, look at `packages`, marked `"type": "packages"`, where `pip` lists `pandas` and `numpy` while `apt`, `cargo`, `gem`, `go` and `npm` are empty. Both objects sit inside `config`, whose own `type` is `"cloud"`, in the example 200 response of the beta Archive Environment endpoint, `POST /v1/environments/{environment_id}/archive`.